Scoping an AWS KMS key to one Claude API Workspace's encryption compartment is done in the KMS key-policy condition, which has to reference the identifier of that compartment. This step applies to a customer-managed encryption key (CMEK) on AWS KMS that isn't bound to a user profile. The identifier to use is the `compartment_id` value, found in the `BetaWorkspace` object that the beta endpoint `POST /v1/organizations/workspaces` (Create Workspace) returns.